A continuous-improvement coordinator works at a company whose logo is green. Looking at a Claude for Manufacturing page, he suggests using the green already in the stylesheet for the headings.

The plugin's artifact style reserves that green. It defines three semantic colors, meaning colors that signal status, and says they are never repurposed as branding. In light mode they are `--good` (#2E7248), `--warn` (#A8641A) and `--critical` (#A93226), and each has a `-soft` tint variant:

```css
/* Semantic, never repurposed as branding */
--good: #2E7248;
--good-soft: #E3EFE7;
--warn: #A8641A;
--warn-soft: #F7EBDA;
--critical: #A93226;
--critical-soft: #F9E9E7;
```

Using `--good` as a company color on headings would break that rule. The style's primary accent is a separate token, `--accent`.